**Server-to-Server OAuth for Zoom backend services**

The GitHub repository anthropics/knowledge-work-plugins contains a partner-built Claude plugin for Zoom, which helps plan, build and debug Zoom integrations. Among the use-case guides in the plugin's general skill is "Backend Automation with Server-to-Server OAuth". Its subject is automating Zoom account operations with Server-to-Server OAuth, usually shortened to S2S OAuth, which provides machine-to-machine authentication.

The guide describes a backend service with two defining traits. No user interaction is required, and the service needs API access across the whole account. Three kinds of work illustrate the scenario: creating and managing an organization's meetings automatically, generating meeting reports, and provisioning and deprovisioning users.

The design has three layers. A cron job or backend service sits at the top and starts the work. Beneath it is a token cache held in Redis, through which the service obtains its access token. At the bottom are the Zoom APIs, which the service calls with account-wide access.

Two of the plugin's skills are required to build this. The oauth skill is the primary one and covers S2S OAuth token management, including caching. The zoom-rest-api skill covers the account management and reporting endpoints that the service calls once it holds a token. A third skill, webhooks, appears in the guide's list of skills used, for real-time event notifications, but it is not one of the two required skills.